**Last I heard, effort was for the big models and Haiku didn't get it. Still true on the cloud platforms?**

No: Claude Haiku 5.5 supports effort, the parameter that lets you trade response thoroughness for fewer tokens. It is the only Claude Haiku model listed, so don't extend that to other Haiku versions.

Its coverage is complete. Claude Haiku 5.5 appears in every cloud platform's Messages API effort list, even the shortest one, Microsoft Foundry (hosted on Azure). It is also in each Managed Agents list: Amazon Bedrock, Claude Platform on AWS and Claude Models on Google Cloud (Anthropic managed).

On the Messages API, set `output_config.effort`; the `low` level suits simple or speed-sensitive tasks.